Three timing measurements for one Claude API call can be the expected result. If the Anthropic SDK sends a request, retries it automatically twice, and then returns, it has made three attempts, and code hooked around the request has run during each one. This behavior belongs to SDK middleware: it runs on every attempt to send a request, and no middleware in the chain is skipped on an automatic retry. Counts and durations collected there describe attempts, not API calls.